EFS test requests, which check an Enterprise Frontier Safeguards (EFS) setup on Claude Platform when the platform holds the bucket, follow the same path as real ones. They include the customer's user profile ID in the `anthropic-user-profile-id` header and travel through the workspace with EFS on. Anthropic attributes these requests to the customer whose ID they carry, so the platform fills them with harmless test content.